Giving Claude "full enterprise-scale codebase context" is the stated purpose of one entry in the Claude marketplace on claude.com. That entry works by linking Claude to the code intelligence APIs of Sourcegraph, so that Claude can draw on those interfaces when working with a codebase. The entry is the Sourcegraph connector, and the quoted wording comes from its own marketplace listing.